Re-uploading a conversation that gets longer every turn adds to the wait on each Claude API call, as in a coding session that runs all afternoon. The lever for this shape is message threads, added on top of prompt caching, which stays in place. Before adopting them, confirm three things about the workload: a task makes more than one call, the code leaves the history unmodified, and neither compaction nor context editing is needed. If any of these checks fails, message threads are a poor fit.